**`sent_by` in a Bedrock `user.message` event**

`sent_by` is the object that identifies the sender of a `user.message` event, which represents a user's message in a Claude Managed Agents session. Anthropic's sample event from the beta Stream Events endpoint on Amazon Bedrock shows a sender that is an AWS IAM role. The object's `type` is `role_actor`, its `arn` gives the role's ARN, and its `role_id` gives the role's ID.

```json
"sent_by": {
  "arn": "arn:aws:iam::111122223333:role/ExampleRole",
  "role_id": "AROAEXAMPLEID",
  "type": "role_actor"
}
```